**Plugins in the Claude Agent SDK**

A plugin packages four kinds of things: skills, agents, hooks, and MCP servers. Hooks run custom code at key points in the agent lifecycle, and MCP (Model Context Protocol) connects external tools and data sources. The Claude Agent SDK supports plugins as one of its Claude Code capabilities, and it loads them by local path.